**No on-demand git fetches when setting up a worktree**

Git's on-demand fetching of objects was stopped for two kinds of repository in Claude Code: ordinary clones, and partial clones with a Bash sandbox configured. In the second kind, the objects are fetched first. The operations affected by this change in version 2.1.309 are creating a worktree and reusing one.